Partway through setup, a production supervisor is asked what time zone the plant's historian logs in. He has no idea, and the person who would know is on leave.

This is an expected case in the `onboarding` skill of the Claude for Manufacturing plugin, which notes that not knowing is very common for rates, machining data and time config alike. The skill tells Claude to record a marked placeholder with its assumption, put it on the gaps list of missing items, and move on. Setup is never blocked.

A placeholder clock has a limit, though. A placeholder source clock is never acted on as verified. A skill that would correlate data across that source refuses and reports the alignment gap instead, per `reference/time-config.md`. The supervisor can finish setup today, and correlation across the historian waits while its clock remains a placeholder.